Data preparation time and cost drop significantly when a ticket classifier can work from a few dozen labeled examples instead of a huge collection. A traditional machine learning process cannot start from so little, since it requires massive labeled datasets, meaning large numbers of tickets already marked with their category. A team that is short on such examples has a clear reason to use Claude, whose pre-trained model classifies support tickets effectively from that small set.